When a plant machine stops, a ranked list of likely causes can be built from the sensor readings leading up to the failure, the maintenance history with its free-text technician close-out notes, photos, and the troubleshooting tree from the manufacturer. Assembling that list is the job of `breakdown-diagnosis`, a skill in the Claude for Manufacturing plugin from Anthropic. The technician remains the person who acts, because the skill's output is in every case a draft for them to apply.